A handler that waits for a reasoning summary before showing any reply has a flaw: on the Claude API, the summary might never come. Claude is free to skip thinking even when the request sets `display` to `"summarized"`, and in that case text is the first thing streamed. The missing piece is the thinking block, which is optional in streamed thinking summaries, so the handler has to accept a stream that opens with a `text` block.